Replacing a whole request struct with a value of another shape, such as a plain number where an object normally goes, takes one generic call in the Anthropic Go SDK. You name the struct type in brackets and pass the substitute value as the argument:

```go
custom := param.Override[anthropic.FooParams](12) // FooParams is illustrative
```

The SDK then sends `12` to the Claude API and not an object. The function, found in `github.com/anthropics/anthropic-sdk-go/v2/packages/param`, is `param.Override`.